**How many Claude Sonnet models are fully supported?**

*I'm building a model dropdown for an internal tool and only want Sonnet versions that Anthropic recommends. What goes in the list?*

Four Sonnet models are Active, the lifecycle state for fully supported, recommended models. Here they are with their tentative retirement dates on Anthropic-operated platforms such as the Claude API:

| API model name | Not sooner than |
| --- | --- |
| `claude-sonnet-4-6` | February 17, 2027 |
| `claude-sonnet-5` | June 30, 2027 |
| `claude-sonnet-5-5` | September 28, 2027 |
| `claude-sonnet-5-6` | December 21, 2027 |

If the tool calls Claude through Amazon Bedrock or Claude Models on Google Cloud (Google managed), check that platform's model table, since partner-operated platforms set their own schedules.